**What permission mode does an Agent SDK app get if I never choose one?**

On Claude Code v2.1.302 or later, a Claude Agent SDK app begins in `default` mode. Two things change that starting point. Your code can set a mode, using `permission_mode` in Python or `permissionMode` in TypeScript, or the app can pick one up from `permissions.defaultMode` in its settings files. If an app with no mode in its code starts in something else, look for that key in the settings files.

Starting in `default` has a practical effect: Claude Code denies a tool call that needs approval unless an allow rule, a hook, your `canUseTool` callback, or a permission prompt tool approves it.